The offset self-check in the Claude for Manufacturing plugin compares the timestamps of one event recorded in two systems. When the skew between them is zero or within recording granularity, the declared configuration is consistent with the data, and it is recorded as checked, with the date. When no shared event exists, the test cannot be run, so the configuration is recorded as unverified and added to the gaps list.